Getting an answer about Claude Enterprise costs in natural language is possible for admins through one of the product's tracking and reporting tools. That tool is Analytics Chat. Anthropic covers it in the webinar "Controlling Cost and Maximizing Value: Guidance for Enterprise Admins", where it sits next to per-teammate spend visibility and Analytics API reporting in the setup for keeping spend visible and within set limits.